A developer gives the model a tool that looks up orders, running under the tool runner of the Anthropic SDK for Rust. One lookup fails inside the tool's own code, and he wonders whether the SDK should report that to his program as one of its own errors.

The Claude SDKs' shared rules, found in the CLAUDE.md of anthropics/anthropic-sdk-rust, say that it should not. A failure inside a tool isn't an SDK failure. The tool runner, one of the SDK's ways to create a message, sends the failure to the model as an `is_error` tool result. The failed lookup thus reaches the model marked as an error. A contributor who works on the tool runner keeps this behavior: the tool's failure becomes an `is_error` tool result and is not turned into an SDK error.